**`INSPECTOR_TLS_KEY_PATH`, `INSPECTOR_TLS_CERT_PATH` and the Apps sandbox**

`INSPECTOR_TLS_KEY_PATH` and `INSPECTOR_TLS_CERT_PATH` make the MCP Inspector page `https`, but they cover the UI listener only. They do not extend to the sandbox that the Apps tab uses to render MCP Apps (tools that carry UI). By default that sandbox's URL is plain `http` on the bind address, so an `https://` Inspector page blocks the app frame as mixed content. The same block occurs when the page gets its `https` from a proxy instead.